**How to move a Ruby application to Claude API version `2026-10-21`**

Two kinds of version number are involved in this task. The `anthropic` gem has a release number such as 2.0.0, which follows SemVer conventions. The Claude API has a dated API version such as `2026-10-21`, and every request uses one. The Anthropic Ruby SDK links the two: requests carry the API version that was current when the installed major version of the SDK was released.

1. **Find the installed major version.** It is the first number of the `anthropic` release that the application runs, and it determines the API version behind each request.

2. **Choose the target release.** Version 2.0.0 of the Ruby SDK is the first one that uses `2026-10-21`. An application on an earlier release is not using that API version yet.

3. **Upgrade across the major boundary.** A new major version of the gem is the route to a new API version. A minor or patch update stays inside the same major version, so it leaves the API version as it was.

4. **Read the migration guide.** Anthropic's guide "Migrating to API version 2026-10-21" explains how to upgrade.

5. **Run the type checker, now and after smaller updates.** The gem ships type definitions in `*.rbi` and `*.rbs` files, which play no part at runtime. The package regards improvements to those files as non-breaking changes, so they do not have to wait for a major release. A routine update can therefore refine the types that a checker such as Sorbet sees, while the API version stays fixed.